**One-line questions make a weak test of thinking replay**

An evaluation made of brief exchanges can report zero dropped `thinking` blocks on the Claude API simply because short turns may not produce any thinking to send back. Opening requests have the same gap, since nothing precedes them, and so does a harness that removes thinking from history. Preserved thinking only checks blocks that are actually replayed. The figure that exposes these blind spots is the replayed-thinking count, which belongs ahead of the drop count in each run's review.